**Paging through Claude Code analytics: do I send `page=2`, `page=3` and so on?**

No, `page` isn't a page number. The Claude Code Analytics API handles large datasets with stable cursor-based pagination. A cursor is an opaque token, taken from the `next_page` field of the previous response, which you pass back as `page` while repeating `starting_at`:

```bash
# First request
curl "https://api.anthropic.com/v1/organizations/usage_report/claude_code?starting_at=2025-09-08&limit=20" \
  -H "anthropic-version: 2026-10-21" \
  -H "x-api-key: $ANTHROPIC_ADMIN_KEY"

# Subsequent request using cursor from response
curl "https://api.anthropic.com/v1/organizations/usage_report/claude_code?starting_at=2025-09-08&page=page_MjAyNS0wNS0xNFQwMDowMDowMFo=" \
  -H "anthropic-version: 2026-10-21" \
  -H "x-api-key: $ANTHROPIC_ADMIN_KEY"
```

Because the cursor is opaque, copy the value that the response gives you rather than constructing one. The token above is only an example. Both requests use an Admin API key.